**New to this, so apologies if it's basic. Does QuickStart, the accounting plugin for Claude, have anything for settings, or for attaching a file to a record?**

It lists three tools for each. For settings, which the tool names call preferences, QuickStart's Claude marketplace listing shows `discover_preferences`, `read_preferences` and `set_preferences`. For attachments and files, it shows `list_record_attachments`, `set_record_attachment` and `upload_temporary_file`. The first two of those names tie attachments to records, and the third refers to uploading a temporary file. Together, these six make up a quarter of the 24 tools that the QuickStart plugin lists.